**Adding an instruction to a running Claude Code cloud session from the terminal**

Suppose Claude Code is working in a cloud session, on cloud infrastructure, and you want to give it one more instruction from your shell. You can post a single message that is queued into the session, and your prompt comes back without any answer from Claude, because the CLI doesn't wait for one. Combine `-p` with `--cloud` and the session's ID, while signed in to your claude.ai account through `claude auth login`:

```bash
claude -p "Also update the changelog" --cloud <session-id>
```